Between sessions, memory in Claude Managed Agents gets verified and enriched. The name for what does this verifying and enriching is dreaming, according to the Code with Claude session on memory and dreaming, which walks through how it happens. The session treats dreaming together with design considerations for memory architectures.